`passWord`, spelled with a capital W, is the casing that the Zoom Meeting SDK's Web Client View uses:

```
passWord
```

Client View is the web integration loaded from the CDN and driven through `ZoomMtg.*` callbacks. The Zoom plugin for Claude, a partner-built plugin in Anthropic's knowledge-work-plugins repository, includes confirming this casing in its checklist for web join failures and timeouts.